**`final_message.content` after a Python tool runner finishes**

`final_message` is the value returned by `client.beta.messages.tool_runner(...).until_done()`, the beta tool runner call in the Anthropic Python SDK that runs Claude's tool loop to completion. Its `content` attribute is a list of blocks, and each block has a `type`. Claude's written answer sits in the blocks whose type is `"text"`, in their `text` attribute.

```python
for block in final_message.content:
    if block.type == "text":
        print(block.text)
```